**Running Claude's code straight in my app is the least work, so that's the obvious default for programmatic tool calling, right?**

Low effort alone isn't enough reason. Client-side direct execution, where your application runs Claude's code locally beside your functions, suits a case that meets three conditions: the application can safely run arbitrary code, you want the smallest implementation, and Anthropic's managed offering doesn't fit your needs. The first matters because this approach executes untrusted code outside a sandbox and is exposed to code injection through tool calls. Anthropic-managed execution is safe and secure by default and is enabled with a tool definition. Use it if you're on a supported platform and model and don't need to run your own execution environment.